`FDA-Clinical-Protocol-Template.md` (clinical-trial-protocol skill, anthropics/healthcare) sets similar requirements in Section 8.1, Efficacy Assessments, for laboratory evaluations and for special assays. The protocol names the specific test components or research laboratory assays, along with the estimated volume and type of specimen needed for each test. If more than one laboratory will be used, it specifies which laboratory does which evaluations or assays. Special instructions for preparing, handling, storing and shipping specimens are explained briefly, and the detailed discussion goes in a separate document, the study's MOP.